**Q: I'm the Owner of our Claude organization. Developers say the Claude Approvals check never shows on their GitHub PRs. What should I look at on my side?**

An Owner or Claude Ship admin has three things to verify when this check, which reports who still has to approve, is missing:

1. Whether your Claude organization qualifies for Claude Approvals under its availability terms.
2. Whether the Claude GitHub App (https://github.com/apps/claude) can access the repository and is linked. Look under **Organization settings > Git providers** at https://claude.ai/admin-settings/source-control.
3. Whether Approvals is turned off. The **Approvals** column and the **Approve** row on **Organization settings > Claude Ship**, at https://claude.ai/admin-settings/claude-ship, show this.